An Enterprise admin who has already set up claude.ai will meet different infrastructure requirements with Claude Cowork. The reason is local execution: when members choose Cowork as a separate option, the default is to run on the user's own machine, where code executes in a kernel-isolated sandbox. Anthropic's cloud handles two other cases. One is any Claude Cowork session on web or mobile. The other is work that runs code or uses files in the unified Claude experience, where Chat and Cowork are combined.